Zero values do the work when Go code enables a tool that Anthropic defines for the Claude API. Leaving `Name` and `Type` unset is correct because the Anthropic Go SDK types them as `constant.*`, and their zero values marshal properly. Only the tool-search params need an explicit `Type`. For the rest, pick the version-suffixed struct ending in `Param`, write it with `{}`, and assign it to the matching `Of*` field of `ToolUnionParam`. Web search, for example, uses `WebSearchTool20260318Param`.

```go
webSearch := anthropic.ToolUnionParam{
    OfWebSearchTool20260318: &anthropic.WebSearchTool20260318Param{},
}
```